The router team rules in the support-desk example of Anthropic's single-agent-loop-kit repository conflicted with one another, and the example plan of 2026-10-08 asked the owners which should win. These are rules about routing order in the prompt file `router.md`. Orders-first (`:17`) clashed with shipping-first (`:18`), and returns-first (`:19`) clashed with mixed requests. The plan added that most of this "disappears once there is no routing."